**Q: My team basically lives in Slack, and I'd love for people to drop a spreadsheet export in a channel and keep asking follow-ups. Is there a Claude Managed Agents example anywhere near that?**

Look at the slack_data_bot cookbook. It takes the data analyst agent, the one that turns a CSV into a narrative HTML report with charts, and wraps it in a Slack bot. A user @mentions the bot with a CSV, and replies continue the same session. The launch-your-agent example bank (collected 2026-06-14) lists three ideas it demonstrates: treating sessions as conversations, using your own app as the interface, and resuming sessions. It names the cookbook as a good reference for founders productizing an agent inside a chat surface.